Watching a subagent's text appear as it is generated in Claude Managed Agents means opening the event stream for that subagent's session thread and opting in to event deltas. The request is `GET /v1/sessions/{session_id}/threads/{thread_id}/stream` with the `event_deltas[]` query parameter, the same one that the session-level stream takes. Previews are limited to the thread on that connection, so other threads' text is not previewed there.